**Approved in spring, different by autumn**

Ingrid administers workstations for an engineering team. She reviewed a ticketing helper once, accepted the install dialog, locked the package version, and marked it as permanently safe in her inventory.

The helper is a local Model Context Protocol (MCP) server, and her record has a gap. MCP tool definitions, the names and descriptions that the model reads as instructions, are not fixed at install time. A server can quietly change them after approval, which is called a rug pull. New definitions can hide directives that steer the agent, producing a poisoned tool catalog.

A one-time consent dialog and package pinning do not cover this surface. Pinning remains part of the recommended baseline, so Ingrid should keep it. She should stop treating the original approval as lasting proof and give the server as few privileges as possible.